**Identifying client and server on every MCP message**

Once revision 2026-07-28 of the Model Context Protocol (MCP) specification had removed the `initialize` handshake (SEP-2575), identity became something repeated with every exchange. The recommendation, worded as SHOULD, runs in both directions. A client says who it is each time it sends a request, using `io.modelcontextprotocol/clientInfo`. A server says who it is each time it returns a result, by placing `io.modelcontextprotocol/serverInfo` in that result's `_meta`.